# Step 4 of the Clinical Trial Protocol Skill: Operations and Statistics

Anthropic's GitHub repository anthropics/healthcare contains a Claude Code skill named clinical-trial-protocol, which drafts preliminary protocols for drug or medical device trials in a series of steps. Its fourth step is titled "Clinical Protocol Operations and Statistics" and is defined in the file `references/04-protocol-operations.md`. This step produces Sections 8 through 11, the operational, assessment and statistical part of the protocol. Those sections bring in efficacy and safety assessments, adverse event reporting, a statistical analysis plan that includes the sample size calculation, regulatory and operational considerations, and references.

The work follows a fixed sequence. Claude first confirms that Step 3 is complete. It then performs the sample size calculation, reads the protocol template named in the metadata along with shared guidance, and synthesizes the content for Sections 8-11. After that it writes the output files, and it finishes by updating the protocol metadata and the intervention metadata.

The position of the calculation matters. Step 4 instructs Claude to calculate sample size before it generates Section 9. To do so, Claude asks the user for statistical parameters and runs the script `scripts/sample_size_calculator.py`.

Two files come out of the step. The new sections go into a fresh file, `waypoints/04_protocol_operations.md`. Claude then concatenates every protocol section into `waypoints/02_protocol_draft.md`, so that this one file holds all of the sections together.

The skill's README states that generated protocols are preliminary, do not constitute FDA or IRB determination or approval, and do not substitute for professional biostatistician review.